# Thinking in Claude models, February to June 2025

Extended thinking is a mode in which a Claude model works through a problem step by step. Two model launches and one beta feature on the Claude API shaped it in the first half of 2025.

Claude Sonnet 3.7 arrived on February 24, 2025. It was a single model with two ways of working: it could produce a near-instant response, or it could show its extended thinking one step at a time. Two other changes shipped that day. Claude Haiku 3.5 gained vision support, which let it analyze images, and a token-efficient tool use implementation improved overall performance when using tools with Claude.

Claude Opus 4 and Claude Sonnet 4 followed on May 22, 2025, both with extended thinking capabilities. A developer who reads thinking output from Claude 4 models needs to know what the `thinking` block holds. By default, these models return a summary of the thinking process. The full thinking is still returned, but it is encrypted and placed in the block's `signature` field. Readable thinking text from Claude Opus 4 or Claude Sonnet 4 is therefore, under the default behavior, a summary.

Interleaved thinking launched in beta on the same date. The feature enables Claude to think in between tool calls. At launch, a request turned it on with the beta header `interleaved-thinking-2025-05-14`, a beta header being the request header value that opts in to a beta feature.

The period closed with news about an older model. On June 30, 2025, a little over five weeks after the Claude 4 launch, Anthropic announced the deprecation of Claude Opus 3.